Letting the model settle the amount of thinking, with the developer nudging it through the effort parameter, is the non-deprecated approach on Claude Sonnet 4.6. The alternative, a hand-set `budget_tokens` value, comes from earlier Claude models and is marked deprecated on Sonnet 4.6; it goes by the name extended thinking. The model-directed, effort-steered mode is called adaptive thinking.